Luca manages tooling for a mobile app studio. He has three guards in Claude Code: one checks tool calls, one screens prompts, and one answers permission requests. He wants to predict what each does when its script crashes.

These guards are hooks on the `PreToolUse`, `UserPromptSubmit`, and `PermissionRequest` events. Once he sets `"onFailure": "block"` on each (Claude Code v2.1.295 or later, or v2.1.328 for `mcp_tool` hooks), a failure has the same effect as exit code 2, the code a hook uses to block, on that event. A failed `PreToolUse` hook blocks the tool call, and a failed `UserPromptSubmit` hook blocks the prompt.

`PermissionRequest` is the exception. Exit code 2 isn't read as a decision on that event, but a failure with `"block"` set denies the request.